A data analyst recomputes her team's search scores in a spreadsheet. Her combined score differs from the one the Python evaluation script printed, because she calculated it row by row and then averaged the column.

The script is `evaluate_retrieval` from the Claude Cookbook guide "Retrieval augmented generation". Precision (the share of retrieved links that are correct) and recall (the share of correct links that were retrieved) are calculated per query, with 0 used when the denominator is empty:

```python
precision = true_positives / len(retrieved_links) if retrieved_links else 0
recall = true_positives / len(correct_links) if correct_links else 0
```

F1, the harmonic mean of the two, is not calculated per query. It is computed once, from the averages:

```python
f1 = (
    2 * (avg_precision * avg_recall) / (avg_precision + avg_recall)
    if (avg_precision + avg_recall) > 0
    else 0
)
```

To match the script, she should average precision and recall first and then apply the F1 formula.